`x-ads-conversion-qa` belongs to X Ads - Automations.app, a Claude marketplace plugin with 12 read-only skills for X Ads (Twitter Ads). The skill tells Claude to confirm four things from sanitized summaries: the event name, the account, the intended trigger and the first/last observed occurrence. It also tells Claude to compare confirmed business events with platform events over matched dates.